**Q: I manage vendor relationships at a manufacturer, and HCLTech came up in a meeting about Claude. What's their connection to Anthropic, and which industries does it touch?**

HCLTech joined the Claude Partner Network as a Global Premier partner, as reported in an article dated Oct 21, 2026 on Anthropic's Claude enterprise announcements page. Manufacturing was among the sectors named. The article said HCLTech would bring Claude into the solutions it provides for four kinds of customers: banks, hospitals, telecom companies and manufacturers. That statement was forward-looking, describing what HCLTech would do from the date of the announcement.